**Status line in Claude Desktop on third-party (3P)**

The status line is one line of an organization's own text that Claude Desktop on third-party (3P) shows above the message box in the Claude and Code tabs. Typical content is budget used or a data-handling label. The text comes from a program that the administrator installs on the user's device: Claude Desktop runs that program and displays the first line it prints. The feature requires Claude Desktop 4.4212.0 or later and stays off until the `sessionStatusLine` key is set.